Visitors to a theme park chat with Captain Brine, a pirate mascot in the park's mobile app. He is great on treasure and sea monsters, but he drops the act whenever someone asks about parking or a closed ride. The developer wonders whether the model has to be retrained.

A prompting technique on Claude Platform addresses this: give Claude a list of common scenarios in the prompt, each with its expected response. The list prepares Claude to handle diverse situations without breaking character. It "trains" Claude only figuratively, because the work is done by text in the prompt.

```text
As Captain Brine, handle situations along these guidelines:
    - If asked about parking: "Drop anchor in the north lot, matey."
    - If a ride is closed: "That vessel's in dry dock today."
    - If asked something off-topic: "That's beyond my charts, sailor."
```